Worried that her traffic reaches Anthropic with no sign of its origin, the developer of a gym workout planner starts adding the company's Azure subscription name to each prompt. The planner calls Claude through Microsoft Foundry, and she figures Anthropic otherwise sees only an anonymous stream from Microsoft.

The extra text isn't needed to identify the account. On each Microsoft Foundry call, Anthropic receives identifiers for the customer's Azure account from Microsoft. They include three items: the tenant, the subscription, and the Foundry resource that the call went to. This holds under both hosting options, Hosted on Azure and Hosted on Anthropic.

She can take the label out of the prompt. If she also wants to know what Anthropic retains from these calls, that is configured for each Azure subscription, and either the Anthropic account team or the Microsoft seller can answer questions about it.